On his first day helping manage Claude for a hospitality group, Andrés is asked to give the events channel a new set of instructions and a booking connector. He scrolls through the Slack channel itself looking for the place to do it and finds nothing he recognizes.

He should open the admin settings for Claude Tag, the second generation of the Claude app in Slack, at `claude.ai/admin-settings/claude-tag`. Under **Claude's access**, the **Channels** tab leads to separate pages for all of Slack, for each workspace, and for each channel. On those pages an Owner or a Claude Tag admin adds bundles (named sets of access and instructions for one kind of work), connectors, plugins, and instructions. The **Claude Tag Admin** permission is part of a custom role and is available on the Enterprise plan. With that role or Owner, Andrés opens the events channel's page and adds both items.